Mateo makes visual material for a small theatre company and has a settled routine with Anthropic's tool for visual work, which he opens by itself rather than from a chat. When he read in September 2026 that it had moved into ordinary conversations, he worried that his routine was about to disappear halfway through the season.

The tool is Claude Design. On September 16, 2026, Anthropic made it work inside Claude conversations too, in beta on paid plans, as part of merging Claude Cowork and chat into one Claude. The change added a way in without removing the old one. Anthropic's wording was direct: "If you use Claude Design on its own, it keeps working as before." Mateo could carry on exactly as he had been, or ask for visual work from within a conversation.